# Questions and Answers: Files, Replies and Stray Geometry in design-space-explore

The `design-space-explore` skill in Anthropic's Claude for Manufacturing plugin applies changed parameters to an existing Autodesk Fusion model to produce a batch of variants. These answers cover what an engineer should expect to find in Fusion and in the conversation.

**Will the base model be changed?**
No. The skill instructs Claude never to modify it in place. Variants are created as new documents or as clearly named configurations of the base, so the original has nothing to approve or roll back.

**How does the engineer learn where the variants went?**
Claude is told to state what was created and where.

**What if geometry appears that nobody requested?**
The skill lists this as a sign that the Fusion connector is replaying an earlier script. A second sign is that read-only calls fail with "cannot modify." In either case the instruction is to stop and ask the user to restart Fusion.

**Can a document be delivered only as a file?**
It cannot. Each document the skill produces is printed in full in the reply, because the person reads the reply and "a document only on disk has been neither seen nor checked." Saving a copy as well is fine, provided it is Word or Excel and never `.txt`.

**What happens to a record meant for another skill?**
Such a record is saved and then summarised. It is never pasted as raw YAML.

**Whose name goes on an approval?**
Claude asks for the name. The skill forbids taking it from the account.